**Q: Sonnet or Opus: which does Athena Intelligence use for what?**

Both, divided by difficulty. At the time of Anthropic's case study on Athena Intelligence, Claude Sonnet 4.5 handled the bulk of the platform's autonomous workflows. Claude Opus 4.6 took on the harder problems, and the case study gives three examples: multi-entity financial modeling, deep legal research across large document sets, and compliance workflows that require high precision. Athena is a startup that pairs an AI-native workspace with an autonomous agent for enterprise knowledge work, with Claude as the core intelligence layer across every major workflow.